Computer use gives Claude screenshots, a mouse and a keyboard for interacting with a desktop environment through the Claude API. As a client-side tool, it depends on your application for two things: supplying the environment and executing the actions that Claude requests. The environment is required to be sandboxed, and a dedicated virtual machine or a container with minimal privileges is the kind of setup that qualifies.